**Can I test my plugin locally against the rules of Anthropic's directory? And if it passes, am I guaranteed to get in?**

You can test it with Claude Code's validator. Run this in your shell, replacing `./your-plugin` with the path to your plugin directory:

```bash
claude plugin validate ./your-plugin --profile directory
```

The `--profile directory` flag needs Claude Code v2.1.305 or later. It finds problems that would get a submission refused by the directory, the catalog that users browse on claude.ai and in Cowork.

A pass is no guarantee, however. The command runs only a subset of Anthropic's directory checks, so also go through the plugin pre-submission checklist on claude.com before submitting at claude.ai/directory/manage.